The discovery skills of GrowthBook Skills, a Claude marketplace plugin, let users search, filter and audit their GrowthBook feature flag inventory. According to the listing, they also surface cleanup candidates, which are picked out based on staleness criteria. The command given for finding and auditing existing flags is:

```
/growthbook:flag-search
```